A person who has never signed up with Zillow can still search U.S. homes and rentals, see Zestimates (Zillow's home value estimates) and run mortgage payment calculations through Claude. Having an account with Zillow is not a condition of use. The Claude marketplace states this on the page for the Zillow plugin, which says that the plugin needs no such account.